A designer working on personalization for a clothing retailer wants the hosted shopping assistant to remember that a shopper prefers wool and to draw on that later. He asks the engineers which calls handle this and whether anything is checked before it is stored.

Three tools in the storefront-mcp-server of anthropics/commerce-agents, the MCP server that a hosted shopping agent on Managed Agents calls, cover it. `get_preferences` is a read that returns the profile plus injected memory facts. `save_memory` is the write, and it is validated and filtered. `recall_memories` is a read.

A note about wool would therefore go in through `save_memory`, subject to that validation and filtering. Engineers who build their own server can pass `build_server` a `memory_store`, a `memory_write_filter`, and a `ShoppingAgentConfig` that holds the memory settings.